**My app uses the Agent SDK and hits `"thinking.type.enabled" is not supported for this model`. Does `claude update` cover this?**

In the Agent SDK, upgrade the SDK package instead of running `claude update`. The error means the request carried a thinking configuration that the selected model no longer accepts, and each model needs a new enough package:

| Model | Minimum Agent SDK version |
| :- | :- |
| Opus 4.8 | TypeScript v0.3.154, Python v0.2.88 |
| Sonnet 5 | TypeScript v0.3.197 |
| Opus 5 | TypeScript v0.3.219 |
| Opus 5.5 | TypeScript v0.3.280 |
| Sonnet 5.5 | TypeScript v0.3.284 |

Any later release also meets the minimum. A TypeScript project moving from Opus 4.8 to Opus 5.5, for instance, must be on v0.3.280 or newer.